A user who starts a financial model audit in Claude for Financial Services without naming a file should be asked which model to review, because the command's instructions tell Claude to request it. If the user does supply a path, hinted as `[path to .xlsx model file]`, the instructions have Claude work from that path. Both rules come from the `debug-model` command in the financial-analysis plugin of Anthropic's GitHub repository anthropics/financial-services.